**A geography pin is validated more than once**

Saving a Claude Managed Agents agent with a pinned geography does not settle the pin's validity for good. The platform repeats the check each time a session is started from that agent, and again for each turn a session handles. In all of these cases the value of `inference_geo` in the `model` object is compared with the workspace allowlist, which is named `allowed_inference_geos`.